What Claude can use in a Slack channel may change when someone edits a Claude Tag Bundle's credentials, domains, plugins, repositories, or instructions in claude.ai. Organization owners and Claude Tag admins keep the ability to make such edits and to create Bundles, some other people have limited editing rights, and a channel's own Bundle is also editable by those who can edit the channel. All of this stays allowed under Claude Tag read-only mode, so Bundle access is only partly locked. The related Claude Tag API is a beta limited to Claude Enterprise organizations.